A software vendor's nightly job lists plugins and downloads their files for code review. The developer tries to confirm each run by looking for its reads in the organization's event log, and finds almost nothing.

The Compliance API Activity Feed records only one kind of read through the Plugins API for Claude Enterprise. Downloading the archive of a member-owned plugin emits `claude_plugin_archive_accessed`. Listing plugins, looking up versions, reading settings, and downloading an organization-owned plugin's files are not recorded.

The one recorded read is not guaranteed either, so a missing event does not prove that no download happened. To confirm its runs, the job should keep its own log of the calls it makes to `GET /v1/organizations/plugins/{plugin_id}/versions/{version}/content`.